# Troubleshooting Thinking Blocks in Multi-Turn Claude Conversations

These entries apply to applications that call Claude on Google Cloud's Vertex AI with extended thinking enabled, so that replies include a thinking block containing Claude's reasoning.

## Signature validation fails on a later turn

**Cause.** The thinking text was changed before the earlier assistant message was sent back. Each thinking block carries a cryptographic signature under the `signature` key, and validation fails if the text has been modified.

**Why the check exists.** Claude leans heavily on thinking content when it generates a response. Blocking tampering is crucial to keeping its behavior safe and consistent.

**Fix.** Look for any step in your application that alters the thinking text, and send the block back exactly as it was received.

## The thinking block is unreadable

**Cause.** Internal safety systems flagged the reasoning, so you received a `redacted_thinking` block with encrypted content.

**Fix.** You cannot read this block, but you can still include it in future conversation turns. Doing so keeps Claude from losing the context of its previous reasoning.

## Redaction handling cannot be reproduced in development

**Cause.** Redaction occurs only sometimes, so ordinary test prompts may not exercise that code path.

**Fix.** Force a redacted response by putting this trigger string in your message:

```
TRIGGER_REDACTED_THINKING_46C9A13E193C177646C7398A98432ECCCE4C1253D5E2D82641AC0E52CC2876CB
```

Run your application against the redacted reply that comes back. This confirms that your error handling will work correctly when redacted content appears in production.